**A validation note about `npx` in plugin hooks**

*Q: I maintain a Claude Code plugin whose hook runs a package through `npx`. My hook hasn't changed, but validation now prints a note about it. What's it reacting to?*

A: It's reacting to the missing version. Claude Code 2.1.359 (January 5, 2027) added a note to `claude plugin validate` for hooks that run `npx` without an exact version. Your hook stayed the same, and the validator gained a new check. Look at each hook command in the plugin that calls `npx` and see whether it names an exact version of the package. After editing the command, run the validator on the plugin again:

```bash
claude plugin validate
```